Getting a token count through Claude Platform on AWS takes AWS credentials (access key ID, secret access key and session token), a region and a workspace ID. Curl signs the request with SigV4, the workspace travels in the `anthropic-workspace-id` header, and the version header reads `2026-10-21`. Everything goes to the `count_tokens` endpoint on the `aws-external-anthropic` host:

```bash
curl https://aws-external-anthropic.$AWS_REGION.api.aws/v1/messages/count_tokens \
    --aws-sigv4 "aws:amz:$AWS_REGION:aws-external-anthropic" \
    --user "$AWS_ACCESS_KEY_ID:$AWS_SECRET_ACCESS_KEY" \
    -H "anthropic-workspace-id: $ANTHROPIC_AWS_WORKSPACE_ID" \
    -H "x-amz-security-token: $AWS_SESSION_TOKEN" \
    -H 'anthropic-version: 2026-10-21' \
    -H 'Content-Type: application/json' \
    -d '{
          "model": "claude-opus-5-5",
          "messages": [{"role": "user", "content": "Hello, world"}]
        }'
```